Ines, a law student, took part in an Anthropic interview and is curious about the grounds Anthropic cites for using her answers. She guesses that research involving model training must rest on a different footing from research that does not.

The Supplemental Anthropic Interviewer Privacy Policy lists the two as separate purposes for Study Participation Data (a participant's responses, associated account data and related metadata): improving the Services and conducting research excluding model training, and the same including model training. The legal bases, however, are identical for both:

- consent, where requested at the point of collection
- scientific research
- legitimate interests

Anthropic describes the legitimate interest as evaluating use of the Services and adoption of new features to inform future development, and notes that its research investigates the safety, inner workings, and societal impact of AI models.